Yesterday a birdwatching app's developer narrowed one conversation's web lookups to two regional ornithology sites, and it worked. Today a new user's conversation cites a general forum again, and he suspects that his setting was lost.

Nothing was lost. In Claude Managed Agents (beta, header `managed-agents-2026-04-01`), domain filters are per-tool web settings named `allowed_domains` and `blocked_domains`. When they are updated mid-session, the new values apply to the rest of that session. The update is session-local and does not apply to the underlying agent, so today's session started without it.

To narrow today's conversation too, he repeats the update there. The session has to be `idle` with no open workflow run. He sends a `GET` for the session, changes `allowed_domains` within `tools`, and sends the complete array back with `POST`, because a `tools` update is a full replacement.